# Troubleshooting: Claude Code isn't compacting near 400K on a native 1M model

**Symptom.** You run Claude Code on a current native 1M model (a Fable model, Sonnet 5 or later, Haiku 5.5, or Opus 4.7 or later), you haven't set an auto-compact window, and compaction happens far from 400K tokens.

**First check.** Run `/autocompact` with no value to see the window, meaning the fill level at which the conversation compacts. In a resumed conversation, wait for a reply from Claude first. Repeat the check after moving to a newer model, because Anthropic can set a different default `auto` window for future models.

**The session runs past 400K.**

- *Resumed conversation.* A session started by resuming a conversation already past 400K tokens, such as with `claude --resume`, uses 1M until the conversation compacts.
- *Session type.* Desktop scheduled tasks, cloud scheduled tasks, and sessions in a self-hosted environment use 1M.
- *Old version.* Claude Code before v2.1.334 uses 1M. A local Desktop session runs the Code tab's version, which can differ from your terminal's.
- *Heavy requests.* Sending more than about 180K tokens of system prompt, tools, and instruction files with each request raises the window for that conversation.

**Fix.** Update Claude Code if it is an older version, or set a smaller window. The exception is the notice `Raised this conversation's auto-compact window`. In that case use fewer tools or shorter instruction files, because a smaller window can refill right after each compaction. In a terminal session, `/autocompact` shows the raised size.

**The session compacts at 200K.** Look for `CLAUDE_CODE_DISABLE_1M_CONTEXT=1` in your environment. With that variable set, models with a native 1M window, such as Sonnet 5 and the Fable models, compact at the 200K boundary.